Among the prerequisites on a key setup page, you may find a step to turn on logging. It appears wherever logging has to be enabled for that key management service (KMS). Its purpose is a record of what Anthropic does with your key under customer-managed encryption keys (CMEK): every operation can be captured in your cloud's audit log. On AWS that log is CloudTrail, where certain error entries are expected.